# Checking a `customHeadersHelper` setup

A `customHeadersHelper` setup, in which Claude Code v2.1.341 or later runs a script to get a token header for a proxy in front of a Claude apps gateway, is verified in two actions: run `/login` on a developer machine, then send a prompt. That confirms the proxy accepts the header. Should the proxy reject a request, look at the paths it exempts from the header (browser sign-in and telemetry) and at whether the script failed.